**Worked example: porting pg_trgm with vsql-extension-builder**

A developer wants the `pg_trgm` trigram extension from PostgreSQL to be available in VillageSQL, which is MySQL with extensions. The developer turns to VillageSQL Skills, a Claude marketplace plugin (page slug `vsql-extension-builder`) whose skills build extensions end-to-end, PostgreSQL ports included, and install VillageSQL Server.

**The prompt.** With the plugin installed, the developer enters:

```
/vsql-extension-builder Port the pg_trgm trigram extension from PostgreSQL to MySQL
```

This request activates the skill's PostgreSQL porting guide and walks through the adaptation. According to the plugin's listing, porting from PostgreSQL to MySQL with this dedicated guide is a common use of the skill.

**The language.** The skill can produce extensions in C++ or in Rust. C++ is its default.

**The work handled along the way.** The listing names the jobs that the workflow takes on:

- generating a scaffold from GitHub templates
- configuring the CMake build
- running tests automatically
- reviewing code with three agents in parallel, named Reuse, Quality and Efficiency
- auditing the result against a CTO critic checklist

**The closing documents.** The last job is documentation. The developer ends up with a README, a TESTING guide, a record of known limitations accompanied by upstream issue drafts, and a structured closing summary.